Training data cutoff describes the broader range of data used for a Claude model. It is distinct from the reliable knowledge cutoff, which marks the date through which the model's knowledge is most extensive and reliable. For the latest models the two dates coincide. Claude Opus 5.6 and Claude Sonnet 5.6 have October 2026 for both, while Claude Fable 5.2 and Claude Haiku 5.5 have June 2026 for both.